The Cost page of the Claude Console (platform.claude.com/cost) uses three selections to decide what it shows:

1. Choose a Workspace, or select "All Workspaces".
2. Choose a model, or select "All Models".
3. Select a month.

The chart, the token cost, and the tool use costs then update based on those choices. Developer, Billing, and Admin users can open the page.